After an acquisition, a platform team inherits repositories on GitHub Enterprise Server, and Claude's sessions that include them stop starting. The team's Claude Code self-hosted environment (public beta on Team and Enterprise plans) runs cloud sessions on its own runners with the Anthropic git proxy, through which Anthropic serves git only for sessions whose repositories are all on github.com.

Turning the proxy off for that environment's runners takes four steps:

1. Remove `--use-anthropic-git-proxy` from the runner's command, and `CLAUDE_RUNNER_USE_GIT_PROXY` from its environment if set.
2. Give the runner git credentials that work without a prompt for every git host its sessions use, github.com included.
3. Allow the runner to reach each of those hosts on port 443 or 22.
4. Restart the runners so that they register without the git proxy.

Each failed session then has to be started again.